**OAuth sign-in for a managed MCP server in Claude Desktop**

OAuth sign-in for a remote managed MCP server, meaning a server that an administrator adds for the organization, runs through the browser, one user at a time. In Claude Desktop the user clicks **Add** or **Connect** and then signs in to the server's identity provider. That provider is the OAuth service run by the server's vendor, for example Google or Box. Once sign-in succeeds, Claude Desktop keeps the resulting token encrypted on the device.